**`GET /v1/organizations/analytics/cost` under a Priority Tier commitment**

`GET /v1/organizations/analytics/cost`, the cost endpoint of Claude Platform's beta Usage and Cost Analytics API, assigns no token cost to requests that a Priority Tier commitment covers. This holds for both money fields: `amount` (after discounts) and `list_amount` (at list prices). The fee for the commitment is billed separately and never appears in this data. Two related charges still apply. Web search performed on those requests is billed at the standard rate, and any request beyond the committed capacity is both served and priced at the standard tier.